**Q: One plugin in a marketplace we use shouldn't run anywhere in the company. How do I block it in Claude Code?**

Set that plugin to `false` under `enabledPlugins` in your managed settings, the organization-wide policy that Claude Code reads on every machine. Write the key as `plugin-name@marketplace-name`:

```json
{
  "enabledPlugins": {
    "deploy-helper@your-marketplace": false
  }
}
```

A managed `false` has two effects. Claude Code blocks the plugin at every scope, so a user or project setting can't bring it back, and it hides the plugin from the marketplace listing. The same managed key works in the other direction too: `true` installs and force-enables a plugin.